The last 14 days of `/mnt/user/data/sales_history.csv` supply the average daily sales figure for the StockPilot inventory report. Dividing the quantity on hand by that average, written `on_hand / avg_daily_sales`, yields the measure called days of cover. Both the formula and the 14-day window are set by the weekly-report skill in Anthropic's anthropics/cwc-workshops repository.